Marisol runs operations at a youth literacy nonprofit and has been staring at a blank document titled "AI rules" for two weeks. Each draft grows to cover every team and never gets finished. Claude Academy's tutorial on data handling and AI use policy for nonprofits breaks the job into six decisions, which she works through with her signer, the leader who approves the policy. Each decision becomes one short section of a one-page policy:

1. Purpose: why the organization uses AI.
2. What is encouraged, what needs a conversation first, and what is off-limits.
3. How Claude handles the organization's data.
4. A person checks the output.
5. Which tools staff use.
6. Policy owner, Primary Owner, signer and review date.

The tutorial is written for Claude's Team plan and also covers Enterprise, and it offers adaptable example text from a fictional organization, Riverbend Community Services.